AdWhispr Ads & Marketing Agent is a plugin listed in the Claude marketplace at claude.com/marketplace/plugins/adwhispr-ads-marketing-agent. Its listing describes two jobs. The first is working on a user's own ad accounts from chat, which covers launching, managing and optimizing them. The second is researching the ads of any brand, so the plugin's research is not limited to accounts the user holds.